The month-end-prep skill in Anthropic's small-business plugin starts once the owner has connected a bookkeeping ledger and at least one payment processor and says "let's close the month." Its instructions tell Claude to take the checklist steps in order, to pause for the owner's input at each gate, and not to advance until the current step is settled. If a connector is missing, Claude is told to ask for a CSV export rather than silently skip the step.